Sending a Claude Code session to the background does not let it skip the bypass disclaimer. The `bypassPermissions` mode needs the user's acceptance of that disclaimer on record, in a background session (one that runs without a terminal and is listed in agent view, a research preview) as much as before the move. What backgrounding preserves is only the ability to reach the mode, with no extra permission added. That ability comes from a flag given at the original launch and carried into the backgrounded session: `--allow-dangerously-skip-permissions`.